**How should I phrase a rate-limit error for Claude?**

*One of my custom tools wraps an API that throttles us. When it does, what text helps `claude-opus-5-6` most? This is on the Claude API.*

State two things: what went wrong and what Claude should try next. For throttling, the `tool_result` block that you return for the failed call could look like this:

```json
{
  "type": "tool_result",
  "tool_use_id": "toolu_01A09q90qw90lq917835lq9",
  "content": "Rate limit exceeded. Retry after 60 seconds.",
  "is_error": true
}
```

The first sentence names the problem and the second gives the next step. Compare that with a bare `"failed"`, which leaves `claude-opus-5-6` without the context it needs to recover or adapt, so it has to guess. The same two-part pattern suits error messages from any client tool, meaning any tool your code runs.